**A colleague told me Perplexity only served Claude to paying customers, and that it had no models of its own. Is either part true?**

Neither part matches Anthropic's customer story about Perplexity. The company used Amazon Bedrock, its AWS infrastructure for AI development, to serve Claude models on both the free and the paid versions of its search engine. Free users were served by Claude 3 Haiku, and paid users could choose Claude 3 Opus or Claude 3.5 Sonnet. On the second point, the story says those Claude models were served alongside Perplexity's internally developed large language models, so Perplexity ran its own LLMs as well as Anthropic's.